**Hiding, restoring, or disabling the display above the prompt during a security scan**

A pane or band that appears above the Claude Code prompt as a vulnerability scan begins in your terminal is the Claude Security plugin's live view, opened by the plugin's mod on Claude Code v2.1.292 or later. You control it in three ways:

* To get it out of the way, use `Ctrl+X X`: the first press turns the pane into a band, and the second hides that band.
* To see it again before the scan ends, type `/claude-security-view`.
* To turn it off, change **Live scan view** after entering `/plugin configure claude-security`.